The written-consent skill in Anthropic's claude-for-legal repository checks during intake whether a written consent is permitted for the action at all. While asking in Step 1 whether the full board or a specific committee will sign, Claude is told to consult the written-consent scope recorded in the practice profile, `~/.claude/plugins/config/claude-for-legal/corporate-legal/CLAUDE.md`. If that scope says certain actions require a meeting rather than consent, the instruction is to "flag it now".